A finance team closing the month has to tell leadership how actuals differed from last month and from budget, and what caused each change. Claude Cowork can draft that commentary directly from the actuals file, covering both comparisons and giving a reason for each movement. Claude Academy describes this Finance workflow in its use case called "Explain a variance" and puts the time needed at roughly 10 minutes.